"Grading rubrics" is the pattern that anthropics/cwc-long-running-agents suggests for subjective work. It gives the evaluator, the separate subagent that grades a build, a set of scoring principles (functionality, design, craft, originality) together with few-shot examples, in place of a binary pass/fail. The README points to the `frontend-design` plugin as a reference. A rubric for subjective work is described as a fourth core piece of the quality loop, but the repository doesn't ship one because it is project-specific.